**Pairing listings in Anthropic's directory**

Pairing links two listings in Anthropic's directory, the catalog of plugins and connectors inside Claude: an MCP connector, which is the listing for one remote MCP server, and a plugin bundle that references that connector. The option is available when both were submitted from the same organization. It is one of the things a developer gains by submitting a remote MCP server as its own connector.